**When a bracketed name matches exactly one directory in the Claude Code sandbox**

To know whether a bracketed sandbox path matches only its own directory, look at the characters on each side of its hyphen. If the left one sorts after the right one, as `r` does before `-i` in `[user-id]` and `t` does in `[post-id]`, the entry has no pattern meaning. Claude Code then applies `./app/[user-id]` to the directory of that exact name and nothing else. The behavior is the same on macOS, Linux, and WSL2, whichever `sandbox.filesystem` list holds the entry.